**Briefing: Intuit QuickBooks in Claude**

Anthropic announced in the Claude changelog that Intuit QuickBooks in Claude is now available. The entry is titled "Intuit QuickBooks in Claude is now available" and is filed under the Claude product and the Plugins feature. It describes the addition as "a plugin for categorizing transactions, reconciling accounts, and managing bills in QuickBooks."

*What the plugin does.* Once the plugin is added, a Claude user can carry out four kinds of work on QuickBooks data:

- The user can categorize QuickBooks transactions.
- Those transactions can be matched to invoices and bills.
- Accounts can be reconciled against bank statements, meaning that the records in QuickBooks are checked against what the bank reports.
- The user can pull profit and loss or cash flow.

The first two tasks work at the level of transactions, the third works on accounts, and the fourth retrieves financial figures.

*Who can use it.* According to the announcement, availability has three parts. The plugin is offered on all plans, so no particular Claude plan is singled out. The region named is the US. The supported surfaces are web and desktop. A person in the US who uses Claude on the web or on desktop therefore meets the stated conditions on any plan.